First impressions of an eval report can be the reverse of the truth if the colouring or plot implies that a higher error rate, cost or latency is an improvement. A second, more cosmetic fault is an axis label with a long run of decimals, `6.838607594936709` for instance, which appears when no formatter is applied. Look for both bugs on the Summary chart of the claude-api skill's full eval viewer before sharing the report.